At a regional clinic network, an IT coordinator signs in to her internal tool with her own Zoom account and wonders whether it can list every employee and schedule meetings on their behalf.

According to the authorization-patterns reference in the partner-built `zoom-plugin` (anthropics/knowledge-work-plugins repository), user-level OAuth cannot do this. Some operations are marked "N/A" for user scopes, which means they require admin-level scopes, the permissions listed for Server-to-Server (S2S) use:

- List all users: `user:read:admin`
- Create a user: `user:write:admin`
- Get any user's meetings: `meeting:read:admin`
- Create a meeting for others: `meeting:write:admin`
- List any user's recordings: `recording:read:admin`
- Delete any recording: `recording:write:admin`
- Access any user's phone: `phone:read:admin`

Her two features therefore need `user:read:admin` for the employee list and `meeting:write:admin` for booking meetings for colleagues.